# Practice exercise: from app name to key in Claude Desktop on 3P

Each managed-configuration setting in Claude Desktop on 3P (third-party) has a name in the app and a key. For each set below, give the keys, their category, and whether they have the "Admin Console" badge that marks keys that also work with Admin Console deployments.

**Set A:** Entra ID tenant ID, Entra ID client ID, Entra ID sign-in flow, Azure AI Foundry API key.

**Set B:** Model list, Disabled models, Model discovery, Default model effort, Always start with the default model, "Use 1M wherever it's available".

**Set C:** Location metadata, Allow incognito chats, Allow keep awake, Allow Developer Mode.

## Answers

**Set A** covers Azure AI Foundry authentication and belongs to Connection. In order, the keys are `inferenceFoundryTenantId`, `inferenceFoundryClientId`, `inferenceFoundryAuthFlow` and `inferenceFoundryApiKey`. The Entra ID settings have identifiers that say Foundry, not Entra. The first three keys have the badge, and the API key does not.

**Set B** covers model selection, which is also filed under Connection. The keys, in order, are `inferenceModels`, `deniedModels`, `modelDiscoveryEnabled`, `defaultModelEffort`, `alwaysStartWithDefaultModel` and `modelPrefer1mContext`. The setting called Disabled models uses the word "denied" in its identifier. All six have the badge.

**Set C** comes from the Capabilities category. The keys are `locationMetadataEnabled`, `incognitoChatsEnabled`, `keepAwakeEnabled` and `developerModeEnabled`, and each of them has the badge.

Across the three sets, `inferenceFoundryApiKey` is the only key that isn't marked for the Admin Console.